Two instructors at a coding bootcamp lead the sessions that feed a class dashboard, but the dashboard shows meetings hosted by everyone on the Zoom account. The teaching assistant who built it wants only those two hosts.

The filtering example in the Zoom plugin's WebSockets event reference, part of a partner-built Claude plugin in Anthropic's knowledge-work-plugins repository, does exactly this:

```javascript
ws.on('message', (data) => {
  const event = JSON.parse(data);
  
  // Only process meetings from specific hosts
  const allowedHosts = ['host1@example.com', 'host2@example.com'];
  
  if (event.event.startsWith('meeting.') && 
      event.payload.object.host_id &&
      !allowedHosts.includes(getHostEmail(event.payload.object.host_id))) {
    return; // Skip this event
  }
  
  processEvent(event);
});
```

An event is skipped only when all three conditions hold: its name starts with `meeting.`, its object has a `host_id`, and that host's email is missing from `allowedHosts`. Everything else reaches `processEvent(event)`, including meeting events without a `host_id`. He puts the instructors' emails in the list.